# A Short History of the Thinking Budget in Claude's Java SDK

Which thinking configuration a Java request to the Claude API should carry depends on the model's generation. Thinking is the reasoning a model does before its answer, and the way to request it has changed in stages.

**Before the 4.6 generation.** The caller fixes a token budget. The number must be at least 1024 and smaller than `maxTokens`:

```java
.maxTokens(16000L)
.thinking(ThinkingConfigEnabled.builder().budgetTokens(4096).build())
```

**Claude Opus 4.6 and Claude Sonnet 4.6.** Here the fixed budget is deprecated. It has not been removed on these two models, but adaptive thinking is what code should send.

**Opus 4.7+, Sonnet 5+ and Fable / Mythos 5/5.1/5.2.** The budget is gone. A request containing `ThinkingConfigEnabled.builder().budgetTokens(N)` is rejected with a 400, and adaptive thinking takes its place.

In adaptive mode Claude judges for itself when thinking is needed and how much. It is the recommended mode for every 4.6+ model, meaning Opus 4.6+, Sonnet 4.6+ and Fable / Mythos 5/5.1/5.2. The request builder accepts the config object directly through an overload, so nothing has to be wrapped in a union type:

```java
.thinking(ThinkingConfigAdaptive.builder().build())
```

The meaning of saying nothing shifted as well. On Claude Opus 4.7 and Opus 4.8, a request that never called `.thinking(...)` meant no thinking. Claude Opus 5 turns thinking on by default, so that same request runs adaptively there, exactly as though `ThinkingConfigAdaptive` had been included.